Each quarter, grants officer Mei emails five colleagues to ask who measures what, how often, and whether the numbers are on course. She wants all of that on one sheet.

An evaluation framework, a measurement plan for a program, is one component Claude can build into an Excel program toolkit. In Claude Academy's example for a tech workforce program, the Evaluation Framework sheet held 12 indicators spanning process, outcome, impact and satisfaction measures. Every indicator showed its target, data source, collection method, frequency, responsible party and current status. Data validation dropdowns offered three status values, On Track, Needs Attention and In Progress, and the status was color-coded. Mei can ask Claude for an evaluation framework with indicators and data collection methods as part of her toolkit. The dropdowns are visible in the opened Excel file, not in the chat preview.